A developer at a bicycle-sharing company has started writing a loop that fetches twenty Claude add-ons, checks whether more remain, and fetches again. All she wants is the ID and name of each add-on that the company itself owns.

With the Plugins API for Claude Enterprise organizations and the Python SDK, that hand-made paging loop is unnecessary:

```python
client = anthropic.Anthropic()

plugins = client.organization.plugins.list(owner_type="organization", limit=20)

# Automatically fetches more pages as needed.
for plugin in plugins:
    print(f"{plugin.id}: {plugin.name}")
```

Iterating over `plugins` pulls further pages as it goes, so the loop does not stop after the first twenty. The `owner_type="organization"` filter leaves out plugins in members' personal marketplaces. Underneath, the call is `GET /v1/organizations/plugins`, which needs an Enterprise Admin API key with the `read:plugins` scope and orders results by `created_at` descending.